**Cleaning up tool arguments without altering history**

A tool runner often wants tidy arguments, and a display layer often wants text without stray whitespace. On Claude models with preserved thinking, such as Opus 5.5, neither cleanup belongs in the history returned to the Claude API, which matches `thinking` blocks against prior messages. Clean a separate copy for execution. The stored transcript keeps `messages` as sent, assistant content as received, text blocks untrimmed, and the original `tool_use.input`. In the Python below, `clean` is an application helper:

```python
import copy

for_execution = clean(copy.deepcopy(tool_use.input))
for_history = tool_use.input  # echoed as the API produced it
```